Sofia maintains a Claude Code plugin and wanted to test how it behaves when one tool is off limits. She ran `claude plugin eval` with the `--disallow-tools` option, and the command came back with an error containing `cannot be disallowed`.

Two things on the command line need checking when `claude plugin eval` reports this. The first is the tool name: Sofia has to give a built-in tool's exact name. The second is the order of arguments: the target of the evaluation goes before `--disallow-tools`. The arrangement looks like this, with placeholders for her own values:

```
claude plugin eval <target> --disallow-tools <exact built-in tool name>
```

Sofia had typed a loose version of the tool's name and had put her target at the end. She corrects the name, moves the target ahead of the option, and runs the evaluation again.